A plant-care app crashes whenever its assistant asks to remove a note that no longer exists. The backend throws an exception, the conversation ends, and the assistant never learns what went wrong.

With the memory tool on Claude Platform, the application runs each file operation that Claude requests and answers in a `tool_result` block. Failures travel the same way. The handler catches the problem, puts the message in `content` and sets `is_error` to `true`:

```json
{
  "type": "tool_result",
  "tool_use_id": "toolu_01C4D5E6F7G8H9I0J1K2L3M4",
  "content": "Error: The path /memories/notes.txt does not exist",
  "is_error": true
}
```

Each memory command has its own error messages. For `delete`, a missing file or directory produces `"Error: The path {path} does not exist"`, the form shown above. These error-handling patterns are similar to those of the text editor tool, so a developer who has implemented that tool will recognize them.